**Q: Which inbound ports do I open on Claude Code self-hosted runners that sit behind the Agent Proxy?**

Only a few, each from specific sources. For runners using the self-hosted Agent Proxy (public beta), allow:

- **The health port**, from probes and monitoring. It is 8080 unless you set `--health-port`.
- **Port 9464**, from monitoring that scrapes session metrics at capacity 1.
- **SSH**, on a VM, if you need it, and only from the network you connect from.

Block other inbound traffic to the runner. If you changed the health port with `--health-port`, open that port in place of 8080. For runners in Kubernetes pods, an example policy in the Claude Code docs covers the inbound rules.